Wanting to avoid permission problems, the owner of a hiking-tour company gave a hired developer the key that sounded most powerful: the one with "Admin" in its name. The developer's trail-description writer can't get a single reply from Claude with it.

On Claude Platform, an Admin API key isn't a bigger version of the ordinary key. It works with the APIs that manage and report on an organization, such as the Admin API and the Compliance API, and it can't call Claude.

Code that sends messages with a key needs a Developer API key, the kind that works with the APIs that call Claude, including Messages, Files, and Managed Agents. The Claude Console calls it an "API key" and lists these keys on its **API keys** page. The trail-description writer should send one of those with each request.